Before pausing prompt screening for a quarter, a developer at a sports ticketing company worries about losing the setup. He expects to retype the scanner's address and custom headers and issue a new signing key when screening returns.

That rework isn't needed with Inference hooks, the Claude Enterprise feature that sends prompts and tool calls to your AI security server for an allow or deny verdict. The endpoint configuration, custom headers, and signing secret are kept under both ways of turning it off:

* **Enforce verdicts** off, on the Inference hooks settings page, which remains available.
* **Allow for your organization** off, in **Data and privacy** settings, which makes the Inference hooks settings unavailable until it is back on.

To resume, he turns **Enforce verdicts** on. After the second route, he re-allows the feature first, since doing so forces **Enforce verdicts** off.